**Zoom Meeting SDK auth: how many tokens, which are mandatory, any deprecated?**

Three tokens, one always mandatory, none deprecated, according to the bot authentication reference in the Zoom plugin of Anthropic's knowledge-work-plugins repository.

- The JWT signature initializes and authenticates the Meeting SDK. It is always required.
- The ZAK token (Zoom Access Key) authenticates as a Zoom user. It is situational, so only some joins need it.
- The OBF token (On-Behalf-Of) is used to join external meetings with user attribution. It is not always required, but the reference lists it as "required Feb 2026".

In practice, every join carries a JWT signature, and the other two tokens depend on the meeting and the circumstances.